**Describing a Claude request in C#**

Before C# code sends anything to Claude, it gathers the details of the request in one place: the token maximum, the list of messages and the model to use. The Anthropic SDK for C# exposes these as the properties `MaxTokens`, `Messages` and `Model`, and the type that carries all three is `MessageCreateParams`.

```csharp
using Anthropic;
using Anthropic.Models.Messages;

MessageCreateParams parameters = new()
{
    MaxTokens = 1024,
    Messages = [new UserMessageParam("Hello, Claude")],
    Model = Model.ClaudeOpus5_6,
};
```